# Questions and answers: member spend reporting with the Claude API

**Which endpoint shows each member's limit next to their spend?**
List Effective Spend Limits, at `GET /v1/organizations/spend_limits/effective`, returns each member's effective spend limit together with period-to-date spend.

**Does it fit my organization?**
It fits a Claude Enterprise organization. Claude Console organizations are not supported. The endpoint defines a single error code of its own, `organization_type_not_supported`, which has HTTP status 400.

**What does a basic request look like?**
No request body is sent and no query parameter is mandatory, so a plain GET with headers is enough:

```bash
curl https://api.anthropic.com/v1/organizations/spend_limits/effective \
    -H 'anthropic-version: 2026-10-21' \
    -H "Authorization: Bearer $ANTHROPIC_API_KEY"
```

The optional parameters are `limit`, `page`, `period[]` and `user_ids[]`. Without `limit`, a page holds up to 20 members.

**How do I tell which member a row belongs to?**
Look at the row's `actor`. For a member, its `type` is `"user_actor"` and it has four more fields: `user_id`, `name`, `email_address` and `deleted`. The `user_id` is a tagged ID such as `user_01WxYzAbCdEfGhJkMnPqRsTu`, the same form that the `user_ids[]` filter accepts.

**Can I key my report on the email address?**
`email_address` is `null` when the account is unavailable or has been deleted, and `name` is `null` in those cases or when no name is set. The `user_id` is always a string, which makes it the better key. The `deleted` flag is true only for deleted accounts.

**Is every actor a user?**
An actor can also have type `"scoped_api_key_actor"`, a scoped Admin API key acting for the organization, identified by `scoped_api_key_id`. Check `type` before reading the user fields.